Two brothers run an Etsy shop selling leather wallets, and they disagree about whether a rival shop is really doing better than theirs. One points at its reviews, the other at its prices, and neither has laid the two shops side by side.

The `compare-etsy-shops` skill in Competitor Shop Tracker for Etsy, a plugin in the Claude marketplace, is made for this. It compares an Etsy shop with one or more competitors on four points: public figures, most viewed listings, prices and categories. Because it accepts more than one competitor, the brothers could add a second wallet shop to the comparison.

The skill is meant for when a seller asks to analyze a shop, compare shops or find competitors. A request from either brother to compare their shop with the rival is the kind of request it covers.